**`CallError::Api` and `CallError::Timeout` as match arms (Rust)**

`CallError::Api` wraps an API error, and `CallError::Timeout` signals a timeout, in the Claude API Rust SDK. A rate limit has no arm of its own in this pattern: it is `CallError::Api` with a guard that tests for `ApiErrorKind::RateLimit`. The last arm converts any remaining error with `.into()` and returns it to the caller.

```rust
use anthropic::{ApiErrorKind, CallError};

match client.messages().create(params).await {
    Ok(message) => println!("{}", message.text()),
    Err(CallError::Api(error)) if error.kind() == ApiErrorKind::RateLimit => {
        eprintln!("Rate limited: {error}");
    }
    Err(CallError::Timeout(error)) => eprintln!("Timed out: {error}"),
    Err(error) => return Err(error.into()),
}
```